**Stage lighting cues with colours inside an object**

A community theatre's lighting app lets the director describe a scene while `claude-opus-5-6` fills in a cue. The cue nests colour and intensity inside an object, and the colour must be a hex code. The developer wants to show Claude a correctly filled cue.

The Claude API offers `input_examples`, an optional field on a user-defined tool. It is an array of sample input objects, each valid against the tool's `input_schema`. Consider it for complex inputs, nested objects or format-sensitive parameters, after writing a clear description, which matters most.

```json
{
  "name": "add_cue",
  "description": "Adds one lighting cue to the show. Use it when the director describes a scene's look. The wash object holds a hex colour and an intensity. It does not fire the cue.",
  "input_schema": {
    "type": "object",
    "properties": {
      "wash": {
        "type": "object",
        "properties": {"colour": {"type": "string"}, "intensity": {"type": "string"}}
      }
    },
    "required": ["wash"]
  },
  "input_examples": [{"wash": {"colour": "#FFB347", "intensity": "60%"}}]
}
```